Subbly's plugin in the Claude marketplace includes a set of archive tools, each named for the kind of record it archives on the Subbly ecommerce platform. They cover bundles, bundle plans, collections, coupons, inventory items, one-time products, orders, plans, subscription products and variants:

```
archive_bundle
archive_bundle_plan
archive_collection
archive_coupon
archive_inventory_item
archive_one_time_product
archive_order
archive_plan
archive_subscription_product
archive_variant
```